An exporter that ran an hour ago and now wants just the remote sessions that have seen activity since then can ask the Compliance API for that subset. This has been possible since December 3, 2026. Two parameters on the remote session list work together: the starting time goes in `updated_at.gt` or `updated_at.gte`, and the ordering is set with `order_by=updated_at`.

```
order_by=updated_at
updated_at.gt=<time>
```